**Q: Just confirming the direction: the migration skill in the Dart and Flutter plugin for Claude moves tests off `package:matcher` and onto `package:checks`, yes?**

Yes, that is the direction. The skill is dart-migrate-to-checks-package, part of the Dart and Flutter plugin for Claude. It replaces uses of `expect` and similar functions from `package:matcher` with their `package:checks` equivalents. The starting point is code written with `package:matcher`, and the destination is `package:checks`, as the skill's name indicates. Its scope is wider than `expect` alone, since similar functions from `package:matcher` are also replaced by the matching `package:checks` forms.